**Q: I want to compare models on my eval right away. Why does Anthropic's model-picking workshop make me audit first?**

The eval-audit-and-sweep skill, found in the rightmodel folder of Anthropic's anthropics/cwc-workshops GitHub repository, makes an eval health audit its Phase 1 and describes it in `references/audit.md`. The folder holds materials for the "Picking the Right Model" workshop at the Code with Claude conference; they are not maintained and do not accept contributions. The reasoning is that a broken eval produces confident-looking numbers that point in the wrong direction. A sweep, meaning a run of the eval across models and inference parameters, only multiplies that misdirection when the eval underneath is broken. The audit therefore comes before trusting the eval to say which model or configuration is better.